**Device-identity claims and the Microsoft 365 connector**

A device-identity claim must accompany sign-in to the Claude for Government Microsoft 365 connector whenever Conditional Access policies require a compliant or managed device. Brokered sign-in, which uses the operating system's account picker, provides the claim directly. Browser sign-in provides it only if the browser itself is integrated with device identity. Examples are Microsoft Edge signed in with the work account on an Entra-joined Windows device, and a macOS browser with the Enterprise SSO integration deployed. Claude Desktop falls back to browser sign-in automatically when the broker is unavailable.